**Q: I want an Agent SDK workshop agent that handles employee questions. I assume anything called a help desk needs the `support` tool category, right?**

Not in this case. The Internal help desk idea in Anthropic's Agent SDK workshop (anthropics/agent-sdk-workshop) routes employee questions against internal docs, and its tool categories are `knowledge` and `memory`. The `support` category isn't part of its mapping. That category appears in three other ideas: Deal desk, QBR prep and Escalation router.

For sub-agents, the workshop gives the Internal help desk `classifier` and `researcher`. The idea works with the workshop's existing tool library, so you can build it without adding a tool.